**Routing Claude Desktop's model requests through a Claude apps gateway**

An organization running a self-hosted Claude apps gateway can have every enabled Claude Desktop tab send its model requests through it, provided the gateway server is on Claude Code v2.1.203 or later. Two changes are needed. On the gateway, add a `desktop` key to the user's policy to opt it in. On the client, Claude Desktop uses a different MDM key from the CLI: in its managed configuration, give the value below to `bootstrapUrl`.

```
<listen.public_url>/user/bootstrap
```